`chronograph-commitment-pacing-planner` belongs to Chronograph LP, a plugin in the Claude marketplace for limited partner (LP) investor teams. It plans forward fund commitments with the goal of reaching a target private capital allocation and then holding it. Two things feed the plan: Chronograph portfolio data and a cashflow-projection model. An agent with the identical name, described as a commitment pacing agent, is also included in the plugin.